**A Python helper that carries its own library list**

Journalist Noor has a Python helper for parsing HTML. It stops with an import error wherever the parsing library is missing, and she wants an agent to run it without a setup step.

Bundled in an Agent Skill's `scripts/` directory, the file can declare its dependencies with PEP 723, a standard format for inline script metadata. The declaration is a TOML block inside `# ///` comment markers:

```python
# /// script
# dependencies = [
#   "beautifulsoup4",
# ]
# ///

from bs4 import BeautifulSoup

html = '<html><body><h1>Welcome</h1><p class="info">This is a test.</p></body></html>'
print(BeautifulSoup(html, "html.parser").select_one("p.info").get_text())
```

The recommended runner is uv:

```bash
uv run scripts/extract.py
```

`uv run` builds an isolated environment, installs what the block declares, and runs the script. If Noor has pipx instead, `pipx run scripts/extract.py` also supports PEP 723.